Support lead Amara wants her agents to ask Claude whether a customer's bug is already tracked in GitLab. She does not want Claude filing issues or leaving comments. Down the hall, the engineering team wants Claude to do exactly those things.

In Claude Tag's GitLab connector, the scope chosen for the personal access token settles this:

| Scope | Access | When it fits |
| :- | :- | :- |
| `api` | Read and write | Required for Claude to create and update issues, post comments, and act on pipelines |
| `read_api` | Read-only | Used instead of `api` when Claude should browse and answer questions but never write |

Amara's case calls for `read_api`, and engineering's calls for `api`. The GitLab role granted to Claude's dedicated account also determines which API calls succeed, so write work needs a sufficient role as well as the `api` scope.